**I haven't set up Google Search Console yet. I believe Rampify still works without it, is that correct?**

Correct. Connecting Google Search Console to Rampify, the SEO plugin in the Claude marketplace, is optional. What Rampify does require is an account with a site added. Linking Search Console adds three things: indexing status, performance data and optimization suggestions. You can therefore begin without it, but those three additions come from the connection, so it is the step to take when you want them available in Claude.